**Zero data retention, customer-managed encryption keys and plugin scans**

Zero data retention and customer-managed encryption keys are examples of compliance configurations that prevent a plugin's content scan. In the Plugins API, a scan prevented this way shows `status` `errored` and a `null` `reason` in its `content_scan` object. No new scan can run for as long as the configuration is in place. Store a new version of the plugin instead: that version is not scanned, and it reads `content_scan: null`. Get a new scan once the configuration is gone.